`files.store.backend` (environment variable `CMA_FILES__STORE__BACKEND`) tells a self-hosted Claude Managed Agents server where to keep the contents of files. It has no default, and while it is unset the Files API is off. Four values are accepted: `azure`, `gcs`, `s3`, and `directory`. The first three work only when the server's `store.backend` setting is `postgres`. The `directory` value is meant for servers that run on one host.